**Q: `scroll_amount` in the computer use toolset: pixels, right?**

No, it counts clicks of the scroll wheel. The `scroll` member of Claude's `computer_toolset_20260801` toolset has four inputs:

- `scroll_direction`: `"up"`, `"down"`, `"left"` or `"right"`
- `scroll_amount`: how many scroll-wheel clicks
- `coordinate` (optional): the `[x, y]` point to scroll at; without it, scroll at the current cursor position
- `text` (optional): modifier keys

This call asks your application to scroll down three wheel clicks at (500, 400):

```json
{
  "type": "tool_use",
  "id": "toolu_01Yc5h8UmZ2xNv4qA7bP9fRd",
  "name": "scroll",
  "toolset_name": "computer",
  "input": {
    "coordinate": [500, 400],
    "scroll_direction": "down",
    "scroll_amount": 3
  }
}
```